Sam, a designer who occasionally ships front-end code, keeps seeing Claude Code stopped when it contacts the team's internal domain. He knows the domain is fine, but he would rather not hand-edit a JSON file.

The blocks come from auto mode, whose classifier by default trusts only the working directory and the current repo's configured remotes. In the CLI, Sam runs `/permissions` and selects the **Auto mode** tab. There he can add an `autoMode.environment` entry for a destination he trusts, or an `allow` rule for a command he wants allowed from now on. Claude Code saves changes to `~/.claude/settings.json` and shows entries from managed settings or the `--settings` flag as read-only.

The tab appears only when auto mode is available to the session. The desktop app's `/permissions` has no such tab; in a local, WSL or SSH session there, he edits the file's `autoMode` block where the session runs.